**Someone started a Cowork task from their phone. Where does that turn up in the Compliance API, and under what name?**

Look in the remote session endpoints (`/v1/compliance/apps/sessions/remote`), available to Claude Enterprise organizations. Its `product_surface`, the field that identifies the product, is `cowork_remote`. That value covers Cowork sessions running in the cloud in Anthropic-managed environments, including ones started on claude.ai web or mobile and cloud runs of Cowork scheduled tasks. In the same list you'll see `claude_tag` for Claude Tag sessions started in Slack and `claude_projects` for the new projects experience, meaning a project's conversation and its threads. Cowork coverage is stable, whereas Claude Tag and the new projects experience are in beta.